Lena, a growth analyst, is puzzled: her company's design-asset connector places high among Claude directory servers, yet relatively few accounts have called its tools.

The **Directory rank** card in the developer portal (a beta metric) explains it. Rank is the server's position among published directory servers, highest first, ordered by the number of distinct Claude accounts that sent it any MCP message in the last 30 days. Every message counts, including `initialize` and `tools/list`, and accounts whose connection attempt never finished authenticating are included. That population is broader than the one behind the **Used a tool** card, which counts only accounts that made a `tools/call`. Lena should present rank as a measure of accounts that contacted the server and use **Used a tool** for actual tool use.